**How to stream a tool-using conversation with the TypeScript tool runner**

The tool runner is a beta helper in the Claude API TypeScript SDK, reached through `client.beta.messages.toolRunner`, that runs a conversation over several iterations and calls each tool's `run` function. These steps make it stream.

1. Define the tool with `betaZodTool` and include `eager_input_streaming: true`. The flag sends tool input while it is being generated. If it is absent, the API holds back each tool-input parameter and the `input_json_delta` data lands in a single burst at the end.
2. Create the runner with `stream: true`.
3. Write two loops. The outer one steps through runner iterations, one message each. The inner one handles the stream events of that iteration.
4. Print text by testing for `content_block_delta` with a `text_delta` and writing `event.delta.text`.

```typescript
import Anthropic from "@anthropic-ai/sdk";
import { betaZodTool } from "@anthropic-ai/sdk/helpers/beta/zod";
import { z } from "zod";

const client = new Anthropic();

const getWeather = betaZodTool({
  name: "get_weather",
  description: "Get current weather for a location",
  inputSchema: z.object({ location: z.string() }),
  run: async ({ location }) => `72°F and sunny in ${location}`,
  eager_input_streaming: true,
});

const runner = client.beta.messages.toolRunner({
  model: "claude-opus-5-6",
  max_tokens: 64000,
  tools: [getWeather],
  messages: [
    { role: "user", content: "What's the weather in Paris and London?" },
  ],
  stream: true,
});

for await (const messageStream of runner) {
  for await (const event of messageStream) {
    if (
      event.type === "content_block_delta" &&
      event.delta.type === "text_delta"
    ) {
      process.stdout.write(event.delta.text);
    }
  }
}
```

The placement of the flag above suits `@anthropic-ai/sdk` 0.136.0 and later, where `betaZodTool` takes it as an option. Projects on an earlier release add it to the returned tool by spreading: `{ ...betaZodTool({...}), eager_input_streaming: true }`.